A fund manager says she backs people as much as products, and a two-line note about the chief executive tells her nothing. She wants enough background on the leaders to judge whether they have delivered before.

Anthropic's initiating-coverage skill, in the equity-research plugin of the financial-services GitHub repository, devotes a section of its Task 1 (Company Research) document to this. The Management Team section contains a 300-400 word bio for each of 3-4 key executives. It adds board composition and governance, insider ownership, and a management track record assessment.

The quality standards say each bio must include the executive's current role, prior experience, key accomplishments and education. The stated aim is enough detail to assess track record and capabilities. The section's word target is 1,000-1,400, and the CEO and CFO are always among the executives researched.